Conversations & SMS for GoHighLevel, the MakeBox plugin on the Claude marketplace, covers more than its name suggests. Its listing states that a user gets all MakeBox tools for GoHighLevel, not only those for conversations. The listing counts these at more than 700 actions and names contacts, calendars, deals, workflows, invoices, emails, social posts and AI agents among the areas they reach, adding "and more" at the end of that list.